**Scripts that survived a message expected to end them**

Three things can explain why scripts are still open after a post-stop message that should have ended them, in Claude Managed Agents (beta) with async tools. The thread may already have been idle when the message arrived. The scripts may be waiting on nothing but your answer. Or the error may have come while a thread was starting to run again, a case with its own handling. These are the conditions on a message that ends scripts, and they also govern a subagent's thread, where every stop but the budget makes the next message end scripts.